Instructors at a drone flight school want the study assistant to consult the course notes on every question, including the easy ones. The developer has a lookup tool and has so far relied on a sentence in the prompt asking for it to be used.

The Claude Messages API has a direct control: `tool_choice`. Setting its `type` to `"tool"` and giving the tool's `name` forces the call, so retrieval runs every time. The Python SDK request below also sets `disable_parallel_tool_use` to `True`. Here `knowledge_base_tool` is the tool definition whose name is `search_knowledge_base`.

```python
response = client.messages.create(
    model="claude-opus-5",
    max_tokens=1024,
    tools=[knowledge_base_tool],
    tool_choice={
        "type": "tool",
        "name": "search_knowledge_base",
        "disable_parallel_tool_use": True,
    },
    messages=[{"role": "user", "content": "What is on the preflight checklist?"}],
)
```

The app then runs the lookup and returns the notes as `search_result` blocks with citations enabled in the tool result, so `claude-opus-5` can cite them.